You deleted an agent's file, yet the agent still exists in the Claude API. That is expected with the `ant` CLI: `ant apply` leaves the resource and warns, and removing lockfile entries' resources that no file declares takes `--prune`. A different situation arises when a teammate edits, archives or deletes a managed resource outside the files. The command then exits with `refusing to apply`, and the flag for applying anyway is `--force`, which overwrites whatever was changed outside the files or creates a replacement.